**Timeline: Zendesk's custom agent builder, from model testing to planned launch**

Zendesk, which provides AI for customer and employee service, built a tool that lets its customers create their own Claude-powered agents for business-specific service work. Anthropic's Zendesk case study describes these stages.

**Model testing.** The team of Abhinay Kathuria, Director of AI/ML at Zendesk, tested models from Anthropic and other providers. It used the testing system shared across Zendesk products, which scores each model on 15 metrics using agents like the ones customers actually write. The team repeats the run whenever a new model comes out.

**Model selection.** Zendesk picked Claude Sonnet 4.6. The model did "exceedingly well" on pilot tasks like reading PDFs, and in Zendesk's testing it needed fewer steps to reach a decision. "A competitor model might come to the same conclusion, but it might take four or five planning turns to get there," Kathuria said. "Sonnet could handle a lot of those in one shot."

**Four months from proof of concept to early access.** Five people built the custom agent builder in that period, working with Claude Code and the Claude Agent SDK.

**The first seven weeks of early access.** Custom agent executions climbed from zero to 1 million.

**Planned general availability.** At the time of the case study, Zendesk planned general availability for its AI Summit in November, and several large customers were preparing to move much more volume onto the agents. Kathuria said, "We have four or five customers who are going to run 20 million tickets through these agents powered by Claude every year."